**Key is valid, vault call says the organization isn't allowed. Should I rotate the key?**

From a `limited` cloud sandbox in Claude Managed Agents (beta), my vault credential request to the Claude API returns 403. I suspect the key expired.

```
The organization that sent this request is not allowed from this sandbox.
```

**Answer:** The message concerns who owns the key, and a valid key can trigger it. A 403 that starts with that sentence is returned for vault or vault credential requests that fail because another organization owns the API key. Move the request out of the sandbox. The Claude API issues this error, so new entries in `allowed_hosts` won't clear it. Leave `unrestricted` networking alone as well, because under it anything in the sandbox can leave.